**Tunnels API: release status**

The Tunnels API, the part of the Claude API that serves MCP tunnels through endpoints such as `GET /v1/tunnels/{tunnel_id}`, is in research preview. It may change without a deprecation period, so code written against it has no guaranteed transition time before a change takes effect. Requests to it carry the beta header `anthropic-beta: mcp-tunnels-2026-06-22`.